`memory_store.created`, `memory_store.archived` and `memory_store.deleted` are the memory store event types in the Claude API's beta webhooks. The data object of each has `memory_store_id`, the ID of the memory store that triggered the event, together with `organization_id`, `workspace_id` and `id`. Because `id` in event data is deprecated, handlers should read `memory_store_id`. The data of an archive event has this shape:

```json
{
  "type": "memory_store.archived",
  "memory_store_id": "<memory store ID>",
  "organization_id": "<organization ID>",
  "workspace_id": "<workspace ID>",
  "id": "<memory store ID, deprecated field>"
}
```